**If I run Claude Code with an API key, whose name is on the usage?**

*A few of us authenticate with keys rather than OAuth. I expected the Claude Code Analytics API to resolve those back to our emails.*

It identifies that usage by key name. Claude Code usage authenticated with an API key appears in the `actor` field as an `api_actor`, and its identifier is `api_key_name` rather than an email address. The `email_address` field belongs to `user_actor` records, which come from OAuth sign-ins. Code that labels records should handle both types, as in this Python function:

```python
def label(actor):
    if actor["type"] == "api_actor":
        return actor["api_key_name"]
    return actor["email_address"]
```

Linking a key name to a person or team is a mapping you maintain yourself.